**PATH not updated after installing Claude Desktop on Windows**

PATH updates on Windows take effect only in new terminal sessions. A terminal window that was already open during the Claude Desktop install therefore keeps its old PATH, and it can look as though nothing was updated. Open a new terminal window to get the updated value.